The Supersei CRM connector lets a user of the Supersei sales CRM manage leads through plain-language requests to Claude. On the lookup side, Claude can find leads that have gone quiet and open a lead's full timeline. On the editing side, it can create or update leads with the user's custom fields, move pipeline stages, assign owners, add notes and schedule follow-up tasks.